Sometimes nobody knows ahead of time which sites a Claude Managed Agents job will read, so `limited` networking with its `allowed_hosts` list does not fit. The other mode for an environment (under `client.beta.environments` in the TypeScript SDK, beta) is `unrestricted`. Its reach goes beyond the web tools: the entire sandbox gains full egress. Offer it to the user with that warning instead of picking it for them, and if they accept, leave secrets and sensitive files outside the sandbox.